**Is there a short checklist for writing the trigger text in a Claude Code plugin agent?**

The agent triggering guide in the plugin-dev plugin ends with a best-practices summary that serves as one. Keep the frontmatter `description:` as flat prose, with only a short summary of the trigger scenarios. Move the detailed scenarios into a body section headed "When to invoke" and write them as prose bullets. Cover explicit triggering, where the user asks directly, and also proactive triggering, where the assistant invokes the agent unasked after relevant work. Describe the situations that the agent should respond to. Keep those trigger scenarios separate from the output format.